**Q: On call, checkout is throwing 500s. Can Claude Code help find the cause, and how should I phrase it?**

Yes, Claude Code can investigate a production incident. Tell it the symptom and what to examine, then say what you want back:

```text
the checkout endpoint started returning 500s an hour ago. check the logs, recent deploys, and config changes, then tell me the most likely cause
```

This prompt supplies the symptom and its timing (500s on the checkout endpoint, starting an hour ago), lists three places to look (logs, recent deploys, and config changes), and asks for the most likely cause. Replace the endpoint, error, and time frame with the details of your own incident.